**I've searched the Claude Console for our Compliance Access Key so I can remove it, and it isn't listed. Where does it live?**

Compliance Access Keys are managed in claude.ai. Open the API settings page (**API** under **Organization settings**) and find the **Keys** section. That is where you delete the key, and its **Scopes** column shows each key's scopes, so you can check that you're removing the right one.

The Claude Console handles a different key type. Console Admin API keys are listed and deleted on the Admin keys page at `platform.claude.com/keys/admin-keys`, and those keys have no selectable scopes.